# The visual rules of an MCP App in Claude

An MCP App is an interactive interface that appears inside a Claude conversation. The Claude client around it is called the host, and the host passes the app style variables, which are CSS custom properties. Claude's design guidelines ask that the app feel native to this setting, and four rules shape how it looks.

**Color.** Every structural element takes its color from the host's tokens: backgrounds, text, borders and icons. A developer's brand colors are welcome for accents and identity, but the core interface stays on the palette that the host supplies. The tokens adjust to light and dark mode automatically. For example, `color-background-primary` is `#FFFFFF` in light mode and `#30302E` in dark mode.

**Type.** Three sizes are in the scale: heading, body and caption. Two weights go with them, regular and emphasized. Holding to this small set produces a clear hierarchy without visual noise.

**Shape and space.** Corner radii and border thicknesses come from a limited set, which keeps the app consistent with the UI around it. Padding is generous and related items sit in logical groups. The designer weighs information density against readability and adapts the layout to the constraints of the viewport.

**Accessibility.** Everyone must be able to use the app. Contrast stays high, with WCAG AA as the minimum. The interface supports keyboard navigation, and visual content has text alternatives. Testing includes assistive technologies.

A sales dashboard built this way would draw its cards, labels and dividers with host tokens and keep the company's own color for a highlighted series. It would set titles, figures and footnotes in the three sizes and describe each chart in text.